An HTTP 200 from Claude Sonnet 5.6 or Claude Opus 5.6 does not prove that the output fits the requested schema. When the output never matches, the call still succeeds at the HTTP level, except on Amazon Bedrock, where it is a 400. A separate failure concerns the schema itself: these two models return a 400 for a strict-tool or structured-output schema that uses a non-JSON-Schema keyword like `nullable`. To catch the mismatch case outside Bedrock, check whether `stop_reason` equals `"schema_enforcement_failed"`.